**A customer shows as Linked, yet billing requests are refused**

The status reads **Linked**, your operator service account has no trouble managing user profiles or sending requests at your own expense, but it can't bill the customer by itself. In Linked billing, part of the Claude Platform OAuth Beta Service, this pattern appears when `disable_operator_only_auth` is on. The refused requests are those from the service account alone, with no customer access token, that set `bill_to: "user_profile"` for a linked customer. Because the status doesn't change, monitor your logs for the error these requests get: `403 user_profile_not_billable`.